**Q: Tool use in the Claude Academy Bedrock course: basics only, or more?**

More than the basics. In "Claude with Amazon Bedrock" on Claude Academy, the tool use module begins with an introduction and then walks through the core steps: tool functions, JSON Schema for tools, handling tool use responses, running tool functions, sending tool results, and multi-turn conversations with tools.

Five further lessons come after those:

- Adding multiple tools
- Batch tool use
- Structured data with tools
- Flexible tool extraction
- The text editor tool

The module finishes with a quiz on tool use, and the course then moves on to Retrieval Augmented Generation.